The Anthropic CLI, invoked as `ant`, is a command-line tool for the Claude API. It exposes every Claude API resource as a shell subcommand, so a developer can work with agents, environments, skills, vaults, files and the other resources directly from a terminal. Because its coverage spans all resources, anything the API offers as a resource has a matching `ant` subcommand.